Priya runs operations at a small furniture wholesaler. A contractor has just deployed a tool that lets Claude search the company's inventory, and she expects to spend a morning installing software on twelve laptops.

She doesn't have to. The contractor built a remote streamable-HTTP MCP server, which is a hosted service that exposes tools to Claude over HTTP. The remote HTTP scaffold reference of the `build-mcp-server` skill, part of Anthropic's `mcp-server-dev` plugin, states: "Once deployed, users add the URL directly — no install step."

Each colleague only needs the server's address. Claude Code users run `claude mcp add --transport http <name> <url>`. People on Claude Desktop or Claude.ai go to Settings → Connectors → Add custom connector and add the URL there.